By the second week of most months, Tomás, a legal researcher who drafts with Claude all day, has reached his individual spending limit. Two colleagues in the same group rarely use theirs, and their allowance sits untouched until the month ends.

Anthropic says pooled budgets in Claude address this pattern. A pooled budget gives a group on an Enterprise account one shared monthly amount, and according to Anthropic this makes people who use Claude heavily less likely to hit an individual limit early in the month while others leave budget unspent. The claim is that an early stop becomes less likely, and Tomás can still reach a limit, because his requests count against his own limit as well as the pool.